**One shared `AnthropicClient`, many support chats. How do I label the traced calls per chat?**

*Do I construct a fresh client by hand for every conversation?*

Derive one from the shared client with `WithOptions`. In the Anthropic C# SDK, `WithOptions` takes a lambda in which a C# `with` expression copies the options and sets `OpenTelemetryRequest`. That option holds the `ConversationId` for OpenTelemetry traces:

```csharp
var conversation = client.WithOptions(options => options with
{
    OpenTelemetryRequest = new() { ConversationId = "conv_42" },
});
var message = await conversation.Messages.Create(parameters);
```

Make the Claude API calls of that chat through the returned client, `conversation` here, so that they are tagged with `"conv_42"`. For another chat, call `client.WithOptions(...)` again with that chat's ID and send its messages through the client that it returns.